The quick start path of the ip-legal `cold-start-interview` skill, in anthropics/claude-for-legal, limits Claude to two parts of the setup interview: Part 0 (role, practice setting, integrations) and Part 1 (practice-area mix). Everything else in the config is written with `[DEFAULT]` markers. In closing, Claude tells the user that a skill's output feeling off usually points to a default worth tuning, and that the whole interview can be run at any time:

```
/ip-legal:cold-start-interview --redo
```